The Activity Feed, the Transparency log, Safety Cases and Safety Notices, and flagged messages are the only Compliance API features that work for a linked Claude Console organization with Enterprise Frontier Safeguards while its parent organization's Compliance API is off. Each requires a credential restricted to that organization.

| Feature | Endpoints |
| --- | --- |
| Activity Feed, with Access Transparency events | `GET /v1/compliance/activities` |
| Transparency log | Under `/v1/compliance/transparency_log/` |
| Safety Cases and Safety Notices | Under `/v1/compliance/review/cases` and `/v1/compliance/review/notices` |
| Flagged messages | `GET /v1/compliance/review/items/{item_id}` |